`disableAllHooks`, when set in a device's Claude Code managed settings, turns off plugin hooks and also the administrator's own managed hooks in Claude Desktop on 3P. An administrator who wants to keep their own hooks should turn off user hooks instead, by setting `allowManagedHooksOnly` to `true` in the managed settings. That key leaves hooks under the managed settings' `hooks` key running. It does stop the hooks of plugins that Claude Desktop delivers, unless the same managed settings install and turn on the plugin.